An engineer at a language-exam preparation company is building a small internal control panel. One tab should show every place that Claude trace data is sent, let a teammate add, change or remove one, offer a button to try one out, and display how each is doing.

On Claude Platform these places are telemetry destinations, used by OpenTelemetry API tracing. Destinations and their workspaces are handled with create, list, update, delete and test requests, and these line up with the tab: list fills the table, create, update and delete back the editing controls, and test backs the try-it button. For the status columns, the response fields include `state` and `delivery_health`.

The requests sit in the beta organization part of the API reference, at `https://platform.claude.com/docs/en/api/beta/organization/telemetry_destinations.md`.